**Q: In an MCP tunnel deployment, is the proxy a Cloudflare piece that just forwards bytes?**

It is neither Cloudflare's nor a plain forwarder. In MCP tunnels on Claude Platform (research preview on the Claude API), the proxy is Anthropic's routing component, and it runs in your network next to cloudflared, Cloudflare's connector. It has three jobs. First, it terminates inner TLS, the encryption layer that runs from Anthropic's back end to the proxy. Second, it checks that upstream IP addresses lie inside an allowed range. Third, it uses the request's hostname to pick the correct upstream MCP server, meaning the private Model Context Protocol server behind the proxy, and routes the request there.